An investor reviewing a wealth technology company asks how far it intends to push automation and how dependent its plans are on one model provider. For Nevis, an AI platform for wealth management, CEO and co-founder Mark Swan has addressed both points. "As we scale, we expect Claude to power an increasing share of our platform, from meeting intelligence to agentic processes," he said. He went further on the agent side: "We see Claude powering some of our most advanced AI agents, enabling fully autonomous operational pipelines that support thousands of financial advisors across the US." These are Swan's expectations for the future. Nevis already uses Claude models in its production agentic pipelines and in workflows such as AI Meeting Agents, Smart Tasks and Smart Emails.